Simple work, such as tagging incoming messages, may be running on a bigger Claude model than it calls for. Picking the faster model outright is not enough, because the whole task won't necessarily finish sooner, and the switch counts as a migration. The Claude API levers here are model selection and effort, swept together on the project's eval.